# Timeline: six Claude Platform changes, October 7 to 15, 2026

This chronology pairs each change with the teams it affected.

**October 7, cache pricing.** Prompt cache reads on Claude Sonnet 5.5 fell from $0.20 USD to $0.10 USD per million tokens, moving from 0.1x to 0.05x of the base input price. Cache writes and every other price stayed put. Cache read prices differ by model, so the figure describes Claude Sonnet 5.5 only.

**October 7, plan benefits.** Claude Max, Ultra, and Team plans started to include monthly API credits.

**October 8, Compliance API.** Two betas landed. The chat endpoints began returning chats from the unified Claude experience for Claude Enterprise organizations, using an existing Compliance Access Key. The API also became able to download Claude Docs documents as Word files.

**October 14, tracing.** OpenTelemetry export launched in beta for following Messages API requests and Claude Managed Agents sessions in an observability platform. The Claude SDK emits spans in Python, TypeScript, C#, Go, Java, PHP, and Ruby. Spans from the API itself require an OpenTelemetry destination added in the Claude Console.

**October 14, AWS.** Scheduled deployments for Claude Managed Agents became available on Claude Platform on AWS.

**October 15, fast mode.** For Claude Opus 5.5, fast mode left research preview, and developers stopped needing to request access. The model received a default fast mode rate limit in the Start, Build, and Scale usage tiers. Teams on Claude in Microsoft Foundry gained the feature the same day for deployments hosted on Azure.